**Q: Some days I use the SDK, other days the `ant` CLI. Do they each need their own project and workspace configuration for Claude Models on Google Cloud (Anthropic managed)?**

One pair of environment variables serves both. Put your Google Cloud project ID in `ANTHROPIC_GOOGLE_CLOUD_PROJECT` and your workspace ID, the value starting with `wrkspc_`, in `ANTHROPIC_GOOGLE_CLOUD_WORKSPACE_ID`:

```bash
export ANTHROPIC_GOOGLE_CLOUD_PROJECT="my-project-id"
export ANTHROPIC_GOOGLE_CLOUD_WORKSPACE_ID="wrkspc_01AbCdEf23GhIj"
```

The SDK client for Claude Models on Google Cloud (Anthropic managed), which is in beta, picks them up, and so does the `ant` CLI. Keep the CLI on the latest version. A version that lacks support ignores these variables, then either sends the request to the Claude API with another credential you've set up or fails with an authentication error.